When work at Medium stalls and a user wants Claude Opus 5.5 to think longer at High, the control sits beside the send button in Claude. The model name appears there, and clicking it offers the choice that changes the level. According to Anthropic's directions, the item to select after that click is Effort.